Some lines in a Claude API Message Batch results file have a `result` with nothing in it except `type`. There is no model output to read and no error response to inspect, because processing of that request was never attempted. The `type` value supplies the reason. A value of `"canceled"` marks a `BetaMessageBatchCanceledResult`, and a value of `"expired"` marks a `BetaMessageBatchExpiredResult`.

```json
{"custom_id": "request-5", "result": {"type": "expired"}}
```